**Q: Quick check before I circulate a draft. In the anthropics/healthcare protocol template, dates go day first with the month spelled out, right? So no 06/23/2015?**

Correct. `FDA-Clinical-Protocol-Template.md`, the template bundled with the clinical-trial-protocol skill in Anthropic's anthropics/healthcare repository, tells writers to use the international date format, day month year, and to write out the month. Its own example is 23 June 2015, so an all-numeric, month-first form like yours would not match.

The same instruction says that all versions of the protocol should have both a version number and a date. On the title page these appear as two placeholders:

```
**Version Number: v.<x.x>**

**<Day Month Year>**
```